A locksmith-dispatch service builds a session that uses two models and tries to cap what it may spend. One model has a familiar ID; the other is called `acme-sonnet` on the team's self-hosted Claude Managed Agents server. The cap can't be applied.

A session can't be given a budget if any of its models has no price, so a single unpriced model is enough to block it. The server's default prices are Anthropic's list prices as of its release. An ID that was added or mapped and doesn't start with a known model's ID needs an entry of its own under `pricing.models`:

```yaml
pricing:
  models:
    acme-sonnet:
      input: "3"
      output: "15"
```

Both figures are US dollars per million tokens, in quotes, and the map can be set only in the settings file. The familiar model needs no entry, because omitted models keep their defaults.